**Q: I just opened Claude Code in my terminal and it started doing things without asking me each time. Is that normal? What controls it?**

That comes from the permission mode. In Claude Code, each session has a permission mode that sets which actions Claude can take without asking you first. For interactive terminal sessions and VS Code sessions, the built-in starting mode is auto mode, where a separate classifier model reviews actions in your place and blocks those it judges unsafe. Settings can change which mode a session starts in, and earlier versions or other surfaces may start differently. If you want to approve edits and commands yourself, use Manual mode, which begins with read-only permissions and asks before it edits files, runs tests or executes commands.